A program reading the JSON output of `claude -p` knows Claude Code paused at a tool call when the result shows `stop_reason: "tool_deferred"`. The tool hasn't run, and its call is still waiting in the transcript. The same result includes `session_id`, plus the call's `id`, `name`, and `input` inside `deferred_tool_use`. A result of this kind comes from a `PreToolUse` hook that returned:

```json
{
  "hookSpecificOutput": {
    "hookEventName": "PreToolUse",
    "permissionDecision": "defer"
  }
}
```